**How to archive a Managed Agents session on Amazon Bedrock with curl**

Claude Managed Agents on Amazon Bedrock has an Archive Session endpoint, part of the beta API reference. It archives one session per call with `POST /anthropic/v1/sessions/{session_id}/archive`.

1. Pick the region. The host is regional, `https://bedrock.$AWS_REGION.amazonaws.com`, so set `AWS_REGION` before anything else. The full URL becomes `https://bedrock.$AWS_REGION.amazonaws.com/anthropic/v1/sessions/$SESSION_ID/archive`.
2. Set `SESSION_ID` to the ID of the session you want archived.
3. Export three AWS credential values: `AWS_ACCESS_KEY_ID`, `AWS_SECRET_ACCESS_KEY` and `AWS_SESSION_TOKEN`.
4. Send the request:

```bash
curl https://bedrock.$AWS_REGION.amazonaws.com/anthropic/v1/sessions/$SESSION_ID/archive \
    -X POST \
    -H 'anthropic-version: 2026-10-21' \
    -H 'anthropic-beta: managed-agents-2026-04-01' \
    --aws-sigv4 "aws:amz:$AWS_REGION:bedrock" \
    --user "$AWS_ACCESS_KEY_ID:$AWS_SECRET_ACCESS_KEY" \
    -H "x-amz-security-token: $AWS_SESSION_TOKEN"
```

The last three lines handle authentication, which uses AWS Signature Version 4 (SigV4), the AWS scheme for signing requests. The `--aws-sigv4` option names the region and the service, and the service here is `bedrock`. The `--user` option passes the access key ID and the secret access key, joined by a colon. The session token travels in its own header, `x-amz-security-token`.

`AWS_REGION` appears twice in the command, once in the hostname and once in the signing string, so a single variable fills both places. The command carries no request body: the method, the path, the headers and the signature make up the whole call.